# Case Study: Merging Two Teams' Agent Skill Collections

Two engineering groups that build on Claude Platform combined their Agent Skills, each defined by a `SKILL.md` file whose frontmatter has a `name` and a `description`. The merged list read `pdf-processing`, `analyze-spreadsheets`, `helper` and `files`.

**The first two names were valid but mismatched.** `pdf-processing` is a noun phrase and `analyze-spreadsheets` is action-oriented. Both forms are acceptable, yet inconsistent patterns within one collection are something to avoid. The groups had three coherent pairs to choose from: `processing-pdfs` with `analyzing-spreadsheets` (gerunds, the suggested form), `pdf-processing` with `spreadsheet-analysis` (noun phrases), or `process-pdfs` with `analyze-spreadsheets` (action-oriented). They took the gerunds.

**The other two names were weak in any pattern.** `helper` belongs with `utils` and `tools` among vague names, while `files` belongs with `documents` and `data` among overly generic ones. Both were marked for renaming.

**The argument for the effort.** One engineer asked whether renaming was worthwhile. The reply listed what consistency makes easier: mentioning Skills in documentation and conversations, understanding a Skill from its name, organizing and searching many Skills, and maintaining a professional, cohesive library.

**Names were only part of the job.** Skill discovery depends on the `description`, which should be specific, carry key terms, and pair what the Skill does with when to use it. The `helper` Skill turned out to write commit messages, so it received this line:

```yaml
description: Generate descriptive commit messages by analyzing git diffs. Use when the user asks for help writing commit messages or reviewing staged changes.
```